**`approve(call)`: the function you supply**

`approve(call)` is developer-written code that decides on a tool call awaiting permission in a Claude Managed Agents session with async tools. It can ask a person or apply a rule, and it should deny when nobody is attending. The Python reference client wraps it as follows:

```python
try:
    with approval_lock:  # a threading.Lock
        result = "allow" if approve(call) else "deny"
except Exception:
    result = "deny"
if result == "allow":
    approved.add(call.id)
send({"type": "user.tool_confirmation", "tool_use_id": call.id, "result": result})
```

The lock shows a person one request at a time. An exception counts as a denial, and an allowed call enters `approved` before the confirmation is sent.